**Q: Someone told me `cache_control` is only for tools I write myself. Our Claude API request also has web search and the wait tool, so are those off limits?**

That's mistaken. All tools accept `cache_control`, including user-defined tools, server tools such as web search, and the wait tool (`wait_20261101`), for which it's the only optional property allowed. Adding it to a tool definition sets a prompt-cache breakpoint at that definition:

```json
"cache_control": { "type": "ephemeral" }
```

The real restriction concerns deferred loading: a tool that sets `defer_loading: true` can't carry `cache_control`, so choose a non-deferred tool for the breakpoint. For `computer_toolset_20260801` and `browser_toolset_20260801`, the property goes on the toolset entry itself and not inside member `configs`.